**Decision guide: matching a priority to a path for Claude on AWS**

Anthropic's on-demand webinar "Enterprise Transformation with Claude on AWS: Paths to Production" sets out four ways to run Claude on Amazon Web Services (AWS). Two are for building: Claude Platform on AWS and Claude on Amazon Bedrock. The other two put a product in people's hands: Claude Enterprise in AWS Marketplace is rolled out, and Claude Desktop on Amazon Bedrock is deployed.

**If the team wants frontier developer features from day one,** look at Claude Platform on AWS, which Anthropic says is built for such teams. It opens the full Anthropic API and leaves billing and sign-in to AWS.

**If AWS has to remain the only data processor,** look at Claude on Amazon Bedrock, where AWS serves Claude. Anthropic notes that this matters for regulated industries, for strict data residency, and for workloads isolated in a VPC (virtual private cloud).

**If the goal is the full Claude Enterprise product,** look at Claude Enterprise in AWS Marketplace. SSO (single sign-on), admin controls and native integrations are included, and charges for seats and usage come through AWS.

**If the company wants the desktop app with prompts and outputs kept inside its AWS boundary,** look at Claude Desktop on Amazon Bedrock. Here the Claude desktop app points at the company's own Amazon Bedrock, which is what keeps that traffic within the boundary.